**The Unverified mark**

**Unverified** is a mark that Claude can put on a custom connector, an MCP server added by URL, while the connector's MCP App is open. It can appear in the conversation, in the side panel, and in full screen. The mark says that Anthropic hasn't verified the connector; it doesn't indicate a fault in the server. People who install the connector from a directory listing don't see it.